The Zebra BI MCP connector is a component included in the Zebra BI plugin for Claude, and it connects to mcp.zebrabi.com. The plugin's listing in the Claude marketplace shows the connector under "What's included", next to the skills that use it to produce charts, tables, variance explanations and data stories from business data.